A `BetaFederationIssuer` object, which the Claude API's beta Get Federation Issuer endpoint returns for a registered external OIDC identity provider, has its `type` set to `"federation_issuer"`. It also includes `id`, `name`, `issuer_url`, `jwks`, `check_jti`, `max_jwt_lifetime_seconds`, `jwks_polling_disabled_at` and `poll_status`. An excerpt of an example response shows several of these fields:

```json
{
  "id": "fdis_01SDCCSbTxrXDpWc1phhtcfK",
  "check_jti": true,
  "issuer_url": "https://token.actions.githubusercontent.com",
  "max_jwt_lifetime_seconds": 0,
  "name": "github-actions",
  "type": "federation_issuer"
}
```